# Annotated Lookup Table: Claude Opus 4.5 Model IDs in Python

An application that reaches Claude Opus 4.5 through more than one provider needs a different model string depending on the route. This Python dictionary covers all six platforms that offer the model. Its keys are the application's own labels, and its values are the exact IDs.

```python
OPUS_4_5_IDS = {
    "claude_api": "claude-opus-4-5-20251101",
    "google_cloud_anthropic_managed": "claude-opus-4-5-20251101",
    "google_cloud_google_managed": "claude-opus-4-5@20251101",
    "microsoft_foundry": "claude-opus-4-5",
    "claude_platform_on_aws": "claude-opus-4-5",
    "amazon_bedrock_runtime": "global.anthropic.claude-opus-4-5-20251101-v1:0",
}
```

Six entries reduce to four distinct strings.

1. The hyphen-dated string is shared by the Claude API and Claude Models on Google Cloud (Anthropic managed).
2. The string with no date serves Microsoft Foundry and Claude Platform on AWS. The Claude API also accepts it, as an alias.
3. Claude Models on Google Cloud (Google managed) joins the date with `@` where the Anthropic managed variant has a hyphen.
4. Amazon Bedrock wraps the dated name in a `global.anthropic.` prefix and a `-v1:0` suffix. That ID belongs to the `bedrock-runtime` endpoint, which is called with the InvokeModel and Converse APIs.

A key named only "aws" or "google" would be ambiguous, since each cloud appears twice with different IDs: Amazon Bedrock differs from Claude Platform on AWS, and the two Google Cloud offerings differ from each other.

The dictionary has a limited life. Claude Opus 4.5 was deprecated on November 23, 2026, keeps functioning in the meantime, and retires on January 22, 2027. Code that reads from this table should be migrated before then, and Anthropic recommends Claude Opus 5.6 as the target.